Workload Identity Federation (WIF) lets a workload with an Idira Secure Workload Access (SWA) identity call the Claude API. The workload takes its JWT-SVID, the short-lived JSON Web Token that SWA issues with the workload's SPIFFE ID, and exchanges it for an Anthropic access token. The exchange works wherever the SWA Agent runs, which covers Kubernetes pods, virtual machines and bare-metal hosts.